**What a developer writes to add an MCP resource or prompt**

*Q: I've built MCP tools before. What does adding a resource or a prompt involve? Do I upload a static copy that goes stale?*

You write a function in your MCP server's code. For a resource, which is data such as a document, the function returns the data. For a prompt, which is a saved message, the function returns the message. A resource therefore doesn't have to be a frozen copy. An event agenda's function, for example, returns the agenda's current text, so whoever attaches it gets the latest session times. Once attached, though, the resource shows the data as it was when that message was sent, so data that Claude must check during a task belongs in a tool.